If Claude is building a chart in one Slack thread and editing a repository in another thread of the same channel, neither job has direct access to the other's state. Claude Tag gives every thread an isolated sandbox to work in. Sharing a channel doesn't merge them: in Claude Tag, separate threads mean separate sessions.